**Unblocking Claude Code in macOS endpoint security software**

When endpoint security software on macOS stops Claude Code from running, the fix is an allowlist rule built on how the program is signed. One pair of values covers both the command-line tool and the binary that ships inside the VS Code extension, because the two are signed identically. The signing identifier to enter is `com.anthropic.claude-code`, and the Team ID is `Q6L2SF6YDW`. That Team ID is shared with other Anthropic apps such as Claude Desktop.